Personalized help is difficult for students to get in large educational environments, and that difficulty lay behind the founding of an AI teaching assistant company. As an undergraduate at UC Berkeley, Yoonseok Yang found that the huge public school offered a limited student-to-teaching-assistant ratio and limited support compared with private or smaller schools. While still a student there he founded Pensive, which now uses Claude to power AI grading and tutoring for higher education.